**Sorting exercise: eight Slack OAuth values into one Claude Managed Agents credential (PHP)**

Suppose you hold these values for a user named Alice: the URL of Slack's MCP server, an access token, its expiry time, a refresh token, a token endpoint, a client ID, a scope list and a client secret. The goal is to store them through the beta Managed Agents API of the Anthropic PHP SDK.

They need a vault first, which is a store of credentials. `$client->beta->vaults->create` takes a `displayName` and a `metadata` array, and the vault it returns has an ID beginning with `vlt_`. One vault can stand for one end user.

The eight values then sort into three depths of the `auth` array:

- **Top level**, beside `'type' => 'mcp_oauth'`: `mcp_server_url`, `access_token` and `expires_at`.
- **Under `refresh`**: `refresh_token`, `token_endpoint`, `client_id` and `scope`. Scopes form one string separated by spaces.
- **Under `token_endpoint_auth`, itself inside `refresh`**: the `client_secret`, next to `'type' => 'client_secret_post'`.

```php
$vault = $client->beta->vaults->create(
    displayName: 'Alice',
    metadata: ['external_user_id' => 'usr_abc123'],
);

$credential = $client->beta->vaults->credentials->create(
    vaultID: $vault->id,
    displayName: "Alice's Slack",
    auth: [
        'type' => 'mcp_oauth',
        'mcp_server_url' => 'https://mcp.slack.com/mcp',
        'access_token' => 'xoxp-...',
        'expires_at' => '2026-04-15T00:00:00Z',
        'refresh' => [
            'token_endpoint' => 'https://slack.com/api/oauth.v2.access',
            'client_id' => '1234567890.0987654321',
            'scope' => 'channels:read chat:write',
            'refresh_token' => 'xoxe-1-...',
            'token_endpoint_auth' => [
                'type' => 'client_secret_post',
                'client_secret' => 'abc123...',
            ],
        ],
    ],
);
```

The key `type` occurs twice in this structure. The outer one identifies the credential as `mcp_oauth`, and the inner one sits in `token_endpoint_auth` with the client secret. `displayName` also appears twice, once for the vault (`'Alice'`) and once for the credential (`"Alice's Slack"`).